An old build machine at an interior design software firm runs an AWS CLI that nobody has updated, and its role was created years ago. The firm wants to give design studios customer-controlled storage for retained Claude prompts and responses through Amazon Bedrock, so a developer audits the AWS side first.

Becoming an Enterprise Frontier Safeguards (EFS) platform on Bedrock requires three things there:

- AWS CLI 2.42.0 or later
- a role whose permissions include `sts:GetWebIdentityToken` and `sts:TagGetWebIdentityToken`
- an AWS account for the customers' traffic

The account needs the most care. It must not be one that has EFS for the firm's own traffic, nor one that has zero data retention. The platform setup turns off EFS and Enterprise Data Controls for that account, and doing so could end its zero data retention as well.